**division:wirte:admin**

`division:wirte:admin` is the exact spelling under which the Zoom plugin's classic OAuth scopes reference lists the scope for viewing and managing divisions; the middle word is "wirte", not "write". The plugin is in Anthropic's `knowledge-work-plugins` repository, and the scope appears in the Zoom User category with the description "View and manage divisions". Its five associated APIs are Create a division, Update a division, Get a division, Assign a division and Delete a division.